An IT administrator at a regional logistics firm manages the company's Claude accounts. She has heard that the way staff reach Claude is about to change, and she wants someone to walk her through moving the organization over before the old setup goes away.

Anthropic has an on-demand webinar for this, titled "Unified Claude: Security and admins Q&A session". It is aimed at admins and security teams, and it gives guidance on migrating an organization to unified Claude before the separate chat and Cowork experience is deprecated. Because it is on demand, she can watch it when her schedule allows. The featured speakers are Amelia Pedone, Customer Success at Anthropic, and Abel Ribbink, Applied AI, Security at Anthropic. Anthropic says attendees will leave knowing exactly how to make the switch.